Before rolling out Claude at a university, Dr. Okafor counts roughly 600 labs, departments, and committees, and she notes that some administrators serve on dozens of them. She needs to know whether that structure will fit and whether it all has to be typed in.

Groups on a Claude Enterprise plan fit this size. Each organization can have up to 1000 groups, so 600 leaves room to grow. A single member can belong to any number of groups, with one caution: belonging to more than 250 can slow performance. An administrator on forty committees is well under that mark.

Dr. Okafor also has a choice about setup. She can create groups manually, or she can have them synced automatically from the university's identity provider via SCIM, the directory sync that brings the provider's groups into Claude.